**"Invalid file type" and "Exceeds context window size" errors**

Invalid file type and Exceeds context window size are two common 400 errors when using the Files API. The first occurs when a file's type doesn't match the content block type, for example an image file placed in a `document` block. The second occurs when the file is larger than the context window, for example a 500 MB plain text file used in a `/v1/messages` request.